**`tests/test_example_s3_session_store_live.py`**

`tests/test_example_s3_session_store_live.py` is the live end-to-end suite for the reference S3 `SessionStore` adapter (a transcript storage backend) in the Claude Agent SDK for Python. It runs against a real S3-compatible backend and stays skipped until the `SESSION_STORE_S3_*` environment variables are set: `SESSION_STORE_S3_ENDPOINT`, `SESSION_STORE_S3_BUCKET`, `SESSION_STORE_S3_ACCESS_KEY` and `SESSION_STORE_S3_SECRET_KEY`. Every run picks a random key prefix and deletes everything under that prefix on teardown. Against a local MinIO server that has a bucket named `test`, the command is:

```bash
SESSION_STORE_S3_ENDPOINT=http://localhost:9000 \
SESSION_STORE_S3_BUCKET=test \
SESSION_STORE_S3_ACCESS_KEY=minioadmin \
SESSION_STORE_S3_SECRET_KEY=minioadmin \
    pytest tests/test_example_s3_session_store_live.py -v
```